A developer making a remote repair app for bicycle mechanics has two kinds of content to display: wiring diagrams from a desktop, where no part may be cut off, and a second camera aimed at the bike, which should fill the window.

The Zoom Video SDK for Windows lets him choose an aspect when subscribing to a share canvas. According to the Zoom plugin's screen share guide, `ZoomVideoSDKVideoAspect_Original` suits screen shares because it letterboxes without cropping and shows all content. `ZoomVideoSDKVideoAspect_PanAndScan` suits camera shares because it fills the window, though it may crop the edges.

```cpp
ZoomVideoSDKVideoAspect aspect = ZoomVideoSDKVideoAspect_Original;
if (type == ZoomVideoSDKShareType_Camera) {
    aspect = ZoomVideoSDKVideoAspect_PanAndScan;
}
shareCanvas->subscribeWithView(mainShareWindow_, aspect);
```

The `type` value comes from the share action's `getShareType()`, so diagrams stay whole while the camera view fills the frame.